The `/ip-clause-review` skill in Anthropic's claude-for-legal repository requires a tag showing where each cited statute, regulation, case or treatise came from. Citations retrieved from a legal research connector carry `[Westlaw]`, `[statute / regulator site]` or the MCP (Model Context Protocol) tool name. Web results carry `[web search — verify]`, citations recalled from training data carry `[model knowledge — verify]`, and those from the counterparty draft or house files carry `[user provided]`. Citations tagged `verify` have higher fabrication risk and should be checked first. The tags are never stripped or collapsed.